**Q: My nightly batch script resends every failed Claude request three times, whatever went wrong. It seems thorough. Any downside?**

Some of those failures aren't retryable. Claude API errors fall into two groups. The retryable group is 429 (rate limit), any status of 500 or higher, and network failures. Other 4xx errors, such as a malformed request or an invalid key, are non-retryable. A 429 caused by a monthly spend cap is not retryable either.

Give each category that you treat differently its own `catch`, `except` or `rescue` clause. The Anthropic SDKs define a distinct class per status so that you can do this, and one broad catch-all throws that distinction away. In Python:

```python
try:
    msg = client.messages.create(...)
except anthropic.RateLimitError as e:       # 429
    ...
except anthropic.InternalServerError as e:  # >=500
    ...
except anthropic.APIStatusError as e:       # other 4xx: don't retry
    ...
except anthropic.APIConnectionError as e:   # network
    ...
```